# Runbook: the Plugins API refused a new version and gave no error code

**Symptom.** A publishing job for a Claude Enterprise organization posts files to `POST /v1/organizations/plugins/{plugin_id}/versions` and receives `400`. The handler looks for `error_code` and finds none.

**Explanation.** This is the normal response to a broken upload requirement. The server stored no plugin or version, and the `message` field describes what is wrong. That message might not cover every problem, so fixing one complaint can reveal another. If the status is `413` with error type `request_too_large`, the request body exceeded 200 MB.

**Checks to run before resending:**

1. *Manifest name.* Open `.claude-plugin/plugin.json`. `name` allows lowercase letters from any alphabet, digits and hyphens, up to 64 characters. `Ops_Kit` fails because of its capitals and its underscore. Spaces and other punctuation fail too.
2. *Duplicate commands or agents.* No two commands may have one name, and the same holds for agents. An item in a subfolder of `commands/` or `agents/` has that subfolder in its name, unless the manifest names the file or subfolder directly. Review any such manifest entries for collisions.
3. *Executables.* Move every file out of a top-level `bin/` directory.
4. *Path characters.* Paths must be relative, contain no `..`, and use only letters, digits, spaces and `_ . - / ( ) ,`.
5. *Path size.* The maximums are 472 characters per path, 12 levels and 255 characters per file name. A folder that wraps the archive counts toward length and depth, and the file name counts as a level.
6. *Near-duplicates.* `Read.md` and `read.md` conflict, as do paths that differ only in Unicode normalization or in trailing dots and spaces.

**If every check passes.** The server performs further checks, so a compliant upload can still be refused. Read the `message` again.